A math-homework hint app on the Claude API is scored pass or fail on 25 problems, with two runs (reps) per problem. The developer has another 75 problems he could add and wonders what the larger set would buy him.

The answer is in the noise floor, the half-width of the paired-difference 95% confidence interval on the target metric. For a pass-rate it is roughly `1/sqrt(n·R)`, where n counts cases and R counts reps. At 25 cases × 2 reps, the floor sits near ±14 points. At 100 cases × 2 reps, it falls to about ±7 points, so four times the cases halves the noise. If he would ship on a 10-point gain, the 25-case eval's floor exceeds that target and the 100-case eval's does not. These figures are approximations for pass-rate metrics.